**Q: New here. Does Anthropic pick the backup models for the SDK's refusal fallback, and how would I disable it in a test?**

**A:** You pick them. The client-side refusal fallback middleware (beta) takes a fallback list in every SDK that has the middleware, and that list has no default. Each entry has the same shape as an entry of the `fallbacks` request parameter, and the middleware tries the entries in the order you wrote them.

For your test, pass an empty list, which turns the middleware off.

The list can be as long as you like and can name any model. The choice affects cost, though: a model that isn't among the permitted fallback models answers at its normal price, and you get no fallback credit for it.